A bookkeeper's nephew, Farid, is customizing the Claude Agent SDK email-agent demo so that she gets a payment-reminder button. He has to declare which inputs it takes, limit the tone to two choices and mark the invoice number as mandatory.

The TypeScript `ActionTemplate` interface, which describes a reusable one-click Action, is where this goes. It requires `id`, `name`, `description` and `parameterSchema`. The `icon` field, an emoji or icon, is optional.

`parameterSchema` is a JSON Schema with `type: "object"` and `properties`. Each property has `type` and `description`, and may add `enum` and `default`. The `required` array is optional.

```typescript
export const config: ActionTemplate = {
  id: "remind_client_payment",
  name: "Remind client about payment",
  description: "Sends a reminder for an overdue invoice",
  icon: "🚀",
  parameterSchema: {
    type: "object",
    properties: {
      invoiceNumber: { type: "string", description: "Invoice number" },
      tone: {
        type: "string",
        description: "Reminder tone",
        enum: ["friendly", "firm"],
        default: "friendly"
      }
    },
    required: ["invoiceNumber"]
  }
};
```